**Q: The original preview of Claude 3 Haiku fine-tuning was text only and in one AWS region, wasn't it? How did people get in?**

That's correct. At the preview launch on July 10, 2024, fine-tuning for Claude 3 Haiku in Amazon Bedrock was available in the US West (Oregon) AWS Region. It supported text-based fine-tuning with context lengths up to 32K tokens, and Anthropic said it planned to introduce vision capabilities in the future. To request access to the preview, customers could either contact their AWS account team or submit a support ticket in the AWS Management Console.